Two people creating Anthropic API keys may be shown different sets of fields, because organization and role determine what appears. The possible fields are Name, Expires, Linked account, and Scope, and they belong to the Create key dialog, which opens from the API keys page of the Claude Console. A missing field can simply reflect the user's organization or role.